A developer looking up Claude Managed Agents limits won't find them in the organization rate limit listing of the Claude Admin API. That listing is scoped to the Messages API and the resources that support it, and it reports the values applied to the organization as a whole. The Rate Limits API serves it at `/v1/organizations/rate_limits`.